**Our CI runner exports one set of AWS keys, but a test passes different keys when it builds the Claude Platform on AWS client. Which set gets used?**

The keys your test passes. When a Claude Platform on AWS client resolves AWS credentials, explicit constructor arguments outrank every other source. The environment comes second, through three variables: `AWS_ACCESS_KEY_ID`, `AWS_SECRET_ACCESS_KEY` and `AWS_SESSION_TOKEN`.

So the runner's exported keys take over once you remove the credentials from the constructor call. At that point they also win over the two remaining sources in the chain, which are the shared AWS profile and then an assumed role or instance metadata.